How an item reaches a Claude Enterprise organization decides whether it gets a malicious-content check. A skill delivered through a connected MCP server is trusted in the same way as other MCP tools and receives no scan, and MCP servers themselves are currently not scanned either. A third-party standalone skill or plugin that a member or owner uploads is checked, along with any skills bundled in the plugin and any hooks shipped with it. These boundaries define the coverage of skill and plugin scanning.